**Anthropic's hosts and `allowed_hosts`**

The `allowed_hosts` list on a secrets file entry tells Claude Code's self-hosted Agent Proxy which hosts may receive that entry's secret. Anthropic's hosts don't belong on it. If one is listed, the secret can reach Anthropic, and so can a Google Cloud ID token that the proxy creates.